Hikers with one bar of signal use a trail-guide app whose developer cares more about small uploads than about which model replies. After a backup model answered once, the app began resending the whole chat.

It uses message threads (beta header `message-threads-2026-08-12`) with server-side fallback on the Claude API, and turns from a fallback model aren't stored. Creating the new thread on the fallback model gets it stored at once. Send the full conversation, the fallback response, and the next message with `"thread": {"type": "create"}` and the `server-side-fallback-2026-07-01` beta header. Set `model` to the `model` in the `fallback_message` entry of `usage.iterations`, and leave `fallbacks` out.

The thread then stays on the fallback model. Choose parameters which that model accepts: the fallback attempt might have run with different settings from those sent, so the API might reject values copied from the first request.